Getting every FP&A (financial planning and analysis) analyst to produce commentary in one format is easier when all of them run the same procedure, each against their own cost center. In Claude, you do this by sharing your skill, for example `variance-commentary`. Colleagues are able to enable and use it, while changing it stays out of their reach. You need a Team or Enterprise plan, and your organization must not have switched sharing off.